A customer's zero data retention (ZDR) ends during the steps in which a platform moves their requests to 30-day retention or pauses them, removes the eligibility mark and marks them again. For that reason, none of those steps should start before the Anthropic account team has confirmed that the customer can be marked for Enterprise Frontier Safeguards (EFS). Later, the customer's requests stay out of any workspace with EFS on until Anthropic approves the user profile. These two checkpoints govern the ZDR-to-EFS move on Claude Platform.